**What has to go into each item of a Claude Message Batch? Is it a different format from a normal Messages call?**

Each request in a Message Batch (many requests sent to the Claude API in one call) needs two parts.

The first is `custom_id`, an ID that you pick. It comes back attached to that request's result, which is how you tell which input a reply belongs to.

The second is `params`, which holds the request itself. Its fields are the ones you already pass to `client.messages.create()` in the Python SDK, such as `model`, `max_tokens` and `messages`. So the format is familiar: your usual request goes inside `params`, with an ID beside it. Some fields aren't supported in batches, and `stream` is one of them.